Qualified eligibility for zero data retention and eligibility for HIPAA are the two data handling statuses that Claude Platform gives to schema-enforced tool calls. The first is subject to restrictions for Covered Models, and the second forbids protected health information (PHI) in JSON schema definitions. The feature is strict tool use, set with `strict: true`, and the endpoint these statuses apply to is the Messages API at `/v1/messages`.